**Q: My Claude Code project seems to use up my plan fast. Can I find out which thread is responsible?**

Yes. In a Claude Code project (Projects is in public beta on Pro, Max, Ultra, Team and Enterprise plans), open **Project settings** and select **Usage**. That view breaks token use down by thread, so you can tell which task consumed the most. It also reports how much went to the project conversation, the chat where Claude coordinates the work. That conversation has a cost of its own, because Claude spends tokens reading what threads report and deciding what to do next. Each running thread is a full session, and several can run at once, which is why a project reaches usage limits sooner than a single session does.